Anthropic's Privacy Policy, Data Processing Addendum, and Help Center articles, taken together, address personal data in two situations. The first is personal data that comes to Anthropic directly from consumers. The second is personal data that Anthropic handles when it acts as a processor for its customers. The three resources explain Anthropic's handling of personal data across both of these cases.